**`PARTICIPANT_VIDEO_ON` and `PARTICIPANT_VIDEO_OFF` in Zoom RTMS**

`PARTICIPANT_VIDEO_ON` and `PARTICIPANT_VIDEO_OFF` are Zoom RTMS events that report whose camera is currently available. The RTMS troubleshooting guide in the partner-built Zoom plugin, kept in Anthropic's knowledge-work-plugins repository, states that this is all they do. They do not automatically switch the data socket to the participant they name. An app that receives `PARTICIPANT_VIDEO_ON` and takes no further step gets no video frames for that participant; it still has to subscribe to the participant's stream separately.